Felix was following a build from his second device when the link to his home computer ended. Earlier, his partner had used that computer and switched the app over to her own Claude account. Felix was using Remote Control, the Claude Code feature for reaching a session from other devices, and it stops when the sign-in of the app running the session changes.

In his case the message reads `Remote Control stopped — the app running this session is now signed in to a different Claude account`. Had his partner only signed out, Remote Control would have stopped as well, with `Remote Control stopped — the app running this session is signed out of Claude`.

Claude Code classes both as authentication errors. Each points Felix to the app that runs the session, so the account signed in there is the thing to check.